Converting a team discussion into concrete next steps, with owners and tasks attached, is the purpose of one skill in the Ando plugin on the Claude marketplace. Users turn to it to plan follow-ups, keep track of commitments, update existing work, or draft and send agreed coordination messages. The skill that works from Ando discussions in this way is named ando-coordinate-work.